# Reference: what admins can do with local Cowork conversations

This entry covers Claude Team and Enterprise organizations where Chat and Cowork are separate options. A local session is one in which Claude's work runs on the user's computer, as opposed to a session in the cloud, which runs on Anthropic's infrastructure.

**Storage.** Cowork keeps the conversation history of local sessions on users' computers. For a session in the cloud, the member's Claude account holds the session and its files instead.

**Retention.** Local conversation history isn't subject to Anthropic's standard data retention policies.

**Central management.** Admins cannot centrally manage or delete local conversation history.

**Retrieval.** Claude Enterprise admins can retrieve local conversation content through the Compliance API.

**Deletion through the API.** Endpoints for deleting local sessions aren't available yet.

**Organizations with HIPAA enabled.** When an organization has enabled HIPAA and has also turned on the Compliance API, Anthropic captures Cowork sessions that run on members' computers, which lets the organization retrieve them through the Compliance API. The window is limited: the API returns sessions from the most recent 30 days, or from the organization's retention period when that period is under 30 days. With a retention period of 14 days, for example, the API returns sessions from those 14 days, and with a period longer than 30 days it returns the most recent 30.